This afternoon Olu, a lab technician, started the sample-report agent by hand, yet the record of its latest run still shows last night. He suspects something is broken.

Nothing is wrong. He is reading `schedule.cron.last_run_at` from the `anthropic_beta_deployment` data source of the Anthropic Terraform provider (public beta), which describes a deployment, a configured instance of an agent. That attribute is the time the most recent scheduled run actually started, and manual runs do not update it. Two more rules apply: the value is null until a scheduled run completes, and it is preserved after the deployment is archived, so it remains readable later.

```terraform
data "anthropic_beta_deployment" "samples" {
  deployment_id = var.deployment_id
}

output "last_scheduled_start" {
  value = data.anthropic_beta_deployment.samples.schedule.cron.last_run_at
}
```